`limit` is an optional numeric query parameter on the Claude API's List Federation Rule Workspaces endpoint, which lists the workspaces where a federation rule is enabled. It is defined as the number of results per page, with a default of 20, a minimum of 1 and a maximum of 100. In practice `limit` has no effect here, since the endpoint returns every workspace enablement in one response.